Team membership in Claude Managed Agents (beta) is part of the lead agent's saved definition. It is declared when the agent is created or updated, and a session started for that agent picks up the roster from the config, so `sessions.create()` needs no list of workers. The declaration also stays out of `tools[]`, even though it gives the agent a new ability. Its home is the top-level `multiagent` field on `agents.create()` or `agents.update()`, with `"type": "multiagent_20261001"`. Amazon Bedrock is the exception, taking only the `coordinator` type in that field.